**Our nightly job lists all Claude API user profiles and flags anyone whose `programs.cyber` is null as not enrolled. Is that reliable?**

It is not. On a beta user profile, `programs.cyber` reports standing in Anthropic's Cyber Verification Program, and `null` means the profile has no status in that program. Only retrieving the individual profile gives the full answer, though. A list or update response can show `null`, or a status other than `active`, for a profile that reads `active` when retrieved.

Have the job retrieve each profile before deciding it has no standing. The request should also send no user-profiles beta header, since `programs` is absent under `user-profiles-2026-09-04` and earlier headers, which serve `trust_grants` instead.